A failed attempt to move Cowork scheduled tasks to the cloud used to be followed by a wait of hours, and the attempt itself was made at once. For accounts where the automatic move had begun, that timing was replaced with a pause of about one minute after the computer wakes and a fresh check every minute while offline. The new timing arrived in Claude Desktop v1.52386.3, released 2026-09-11.